**Checklist for moving from the `ant` worker to webhooks**

*We run the `ant` CLI worker for Claude Managed Agents self-hosted sandboxes. What's the minimum to make it webhook-driven?*

You'll need an SDK worker in Python, TypeScript, or Go, because the `ant` CLI doesn't support webhook triggering. The setup then has three steps:

1. In the Claude Console, define a webhook endpoint that listens for `session.status_run_started`. Anthropic must be able to reach that endpoint.
2. On the handler host, export the webhook signing key alongside the environment ID and environment key:

```bash
export ANTHROPIC_WEBHOOK_SIGNING_KEY="whsec_..."
```

3. Write a handler that starts the worker when the event arrives, drains the work queue, and passes each claimed item to `handle_item()` (`handleItem()` in TypeScript, `HandleItem()` in Go).

Prebuilt self-hosted workers are in beta, under the `managed-agents-2026-04-01` header.